**Q: A colleague told me that a pregnancy during a trial counts as an adverse event, so I figured the template in Anthropic's clinical-trial-protocol skill treats it as one. True?**

It doesn't. `FDA-Clinical-Protocol-Template.md`, part of that skill in the anthropics/healthcare repository, says under 8.3.9, Reporting of Pregnancy: "Pregnancy is not an adverse event." The template adds that some studies will nonetheless require unique considerations if a pregnancy occurs during the study, and it gives pregnancy its own heading. You complete 8.3.9 when it is applicable to your trial, and when it isn't, you note it as not applicable.